Some agents at a travel-guide publisher look things up online, and others only edit drafts. All their model calls pass through an `anthropic-messages` model gateway that turns away requests carrying web tools. The publisher is upgrading self-hosted Claude Managed Agents from 0.16.0 and wants to avoid failed model calls afterward.

For upgrades from 0.16.0 or earlier, the remedy is to delete every `web_tools` setting in the new release's files. The effect differs by agent:

- An agent that names a web tool and leaves it switched on is refused by the server.
- Every other agent loses the web tools without any error.

The second case is the easy one to miss. Before upgrading, the developer should review which agents depend on web tools, since no error will point to the ones that quietly lost them.